# Questions about the reach and lifetime of network secrets in Claude Code

A network secret is an API key or token saved on an Anthropic-hosted cloud environment, available on Pro, Max, Ultra, Team and Enterprise plans.

**What decides whether a request carries the key?**
The host does. Anthropic's agent proxy compares the request's host with the hosts listed on the secret and attaches the key on a match.

**Is the secret limited to sessions started by the person who saved it?**
No. It applies to the environment's sessions, whoever started them.

**Can a session call the API if the network access level blocks that host?**
Yes. A host listed on a secret becomes reachable even when the access level, such as **Limited**, wouldn't allow it. Hosts that never get a secret are the exception. Under the unified HIPAA configuration, the host first needs an Owner's approval.

**Should I save a GitHub token as a network secret?**
There's no need. GitHub requests are authenticated by the GitHub proxy, and the agent proxy never adds your secret to them.

**Which other traffic goes without a secret?**
Requests to some CDNs skip the agent proxy, and Claude Code's telemetry export never gets a secret. The Anthropic API and certain public package registries are excluded as well.

**Does archiving the environment remove its secrets?**
Don't count on it. Secrets can remain stored afterward, so delete unwanted ones before archiving. Let running sessions that depend on them finish, because archiving can cut off their access. Cloud scheduled tasks need attention at the same time: archiving turns off those using the environment, so point them at another one first.